**Which URL identifies GitHub Actions as a token issuer to Anthropic?**

The address is `https://token.actions.githubusercontent.com`. An organization that sets up workload identity federation for its GitHub workflows passes that string as `issuer_url`, chooses a `name` such as `"github-actions"`, and sets `jwks={"type": "discovery"}`. The three values go to `client.beta.organization.federation.issuers.create`, a Claude Admin API method in the Anthropic Python SDK, and the returned object's `id` is what a federation rule later takes as `issuer_id`. Only an `org:admin` OAuth token authorizes this request.